**Postmortem: a library-catalog bot that reported books as missing**

*System.* A catalog assistant on the Claude API, using `claude-opus-5-6` and a manual tool loop, with two user-defined tools that our server runs: `search_database` and `send_email`.

*What users saw.* During a database outage, the assistant told patrons that well-known titles were not in the collection. Some turns that needed two lookups were also handled out of step.

*The contract.* When a response contains a `tool_use` block (Claude's request to call a tool), the application executes the tool with the provided input, returns the outcome in a `tool_result` message, and continues the conversation. Our loop bent this contract in two places.

*Defect 1: failures disguised as data.* The wrapper around `search_database` caught every exception and returned an empty list. The result therefore looked like a successful search with zero matches. A failed execution should instead be marked with `"is_error": true` and carry a message that says what went wrong, such as "Catalog database timed out; no search was performed." Given a result flagged this way, Claude (Claude Opus 5.6 in our deployment) will typically acknowledge the error and then attempt a different approach or ask for clarification.

*Defect 2: answering only the first call.* The loop took the first `tool_use` block, ran it and sent a new request. A single response can hold several tool requests, and every one of them has to be handled before the conversation proceeds.

*Fixes.*
1. Exceptions now produce error results with a descriptive message.
2. The loop runs all requested calls and returns their results in a single `user` message.
3. If we adopt async tools, a slow call will appear in that same message as a running result, with its outcome following in a later message.